# Worked example: a generic tablet and a reformulated version

Suppose a protocol writer brings two hypothetical products to the clinical-trial-protocol skill, a Claude Code skill in Anthropic's anthropics/healthcare repository on GitHub. Product A is a generic copy of an approved oral tablet. Product B delivers an approved drug by a new route.

**Routing.** The skill's pathway decision sends a generic to the ANDA (abbreviated new drug application) track, so Product A goes there. A changed dose, route, indication or formulation of an approved product leads to the 505(b)(2) track, which covers Product B. A new chemical entity would have gone to the NDA track and a biologic to the BLA track.

**Product A.** Claude is instructed to find the Reference Listed Drug (RLD) in the Orange Book. It records the NDA number and drug name, the active ingredients with their strength, the dosage form and route (here, tablet and oral), patent numbers with expiration dates, the therapeutic equivalence (TE) code, and the exclusivity expiration, which is the date when a generic can be approved. By the skill's account, only bioequivalence work is needed: a single-dose pharmacokinetic (PK) study and, where applicable, a steady-state one. The RLD's data removes the need for efficacy or safety trials.

**Product B.** Here the query goes to Drugs@FDA, for similar approved products. Claude gathers the approval history for the indication, the changes from the reference product that required new data, bridging study designs from precedent 505(b)(2) applications, and earlier 505(b)(2) approvals for this kind of modification. The skill says the data requirement depends on the change. RLD safety and efficacy data may cover some aspects, and the typical package is one pivotal trial plus bridging studies, for example BA/BE studies, dose-ranging or PK in a new population.

Both results are preliminary and carry no FDA approval.